Finding out who disabled an Anthropic telemetry destination, a caller or the API, and why the API did so when it was responsible, means reading one read-only attribute with four nested attributes: `caller`, `invalid_address`, `redirect` and `sustained_failure`. That attribute is `disabled.reason`. It lives under `items.state`, which holds both `disabled` and `enabled`, in the Anthropic Terraform provider's `anthropic_telemetry_destinations` data source.